Some context about a system appears in neither its code nor its docs, and a person who knows the system well can supply it. Starting that person from a bootstrapped draft spares them hours of researching and building a threat model from scratch. The model can then ask Shostack's four questions: "What are we building? What can go wrong? What are we doing about it? Did we do a good job?" Anthropic describes this as the optional interview step in its May 2026 guide to working with Claude Opus, "Using LLMs to secure source code".